**Listing groups through the Claude Compliance API**

To obtain a list of groups from the Claude Compliance API, a client sends a GET request to the groups path, with no group identifier added after it:

```
GET /v1/compliance/groups
```

The path ends at `groups`, following the `/v1/compliance` prefix. Anthropic's API reference on platform.claude.com places this operation on its Groups page and gives it the name List Compliance Groups.